An editor, Gabriel, spent weeks refining a Project in claude.ai with the magazine's style rules and reference files. When he mentions Claude in the editorial Slack channel, none of those rules show up, and he goes looking for a way to link the channel to his Project.

That link doesn't exist. Projects in claude.ai are separate from Claude Tag: Claude doesn't read a Project's instructions or knowledge in Slack, and a channel can't be pointed at a Project.

The right home for the style rules is the channel's custom instructions, standing guidance that Claude reads in every session at that scope and that outranks channel memory. Channel members can set them for the channel from its Configure page. An Owner or a Claude Tag admin can set them as well.